**Before I write any eval code for a client's Claude app, what should I ask them to dig up?**

Ask about three pieces:

- **Test cases.** An informal spreadsheet qualifies.
- **A grader or scoring function**, meaning whatever judges an output.
- **A harness or script** that runs the app over a set of inputs.

Use whatever turns up and build only what is missing. If the client has a spreadsheet and a scoring function but no script, the script is the part you add. State which pieces you are reusing and which you are adding before you write anything, so that the client has the split in front of them from the start.